Scanning twelve warehouses for stock mismatches takes a retail inventory agent about ten minutes. Mismatches turn up from the first minute, but the developer holds everything back until the scan ends, so Claude has nothing to tell the store manager in the meantime.

Async tools on the Claude Messages API remove that delay. The application first answers the slow call with a `tool_result` block whose `status` is `"running"`, and later sends another `tool_result` for the same call, which is called a late result. A late result can itself be a running result. Reuse the earlier call's `tool_use_id`, set `status` to `"running"` again, and put the mismatches found so far in `content`. Claude gets the output while the scan continues.

Two results for one call need a response from Claude between them, and each update costs a request and a response.